Teams that want to manage their library of RFP (request for proposal) response content and work on response projects from inside Claude can do so with the Loopio plugin, provided they hold an active Loopio subscription. The plugin links Claude to two parts of a Loopio account: the content Library, which users can securely access and manage, and Projects, which they can coordinate and respond to with Claude. Its Claude Marketplace listing calls Loopio "the AI-powered RFP and proposal response platform."